Amara has been handed a compliance API key and asked to write a small job that reads a document from a Claude project. She has the URL ready but does not know where in the request the key should go.

For the Compliance API's Get project document content endpoint, the example request sends the key as a bearer token. That means the `Authorization` header holds the word `Bearer`, a space, and then the key:

```bash
curl https://api.anthropic.com/v1/compliance/apps/projects/documents/$DOCUMENT_ID \
    -H 'anthropic-version: 2026-10-21' \
    -H "Authorization: Bearer $ANTHROPIC_COMPLIANCE_API_KEY"
```

Amara stores her key in the `ANTHROPIC_COMPLIANCE_API_KEY` environment variable and follows this pattern. The endpoint also lists an `x-api-key` header as optional, but the example request leaves it out and authenticates through `Authorization`.